When a bookkeeper running his own practice asks Claude to find a way into one of his business apps, the search lists the same app twice, and he wonders whether something was set up wrong. The discovery file of the build-connector skill in Anthropic's Small Business plugin expects this. A hit from `ToolSearch`, the tool that finds connectors already configured for the session, may come back as the owner's own entry and again as the plugin's registration, named in the form `small-business:<name>`. The two results are one connector. The skill tells Claude to use whichever entry is authorized. If both are authorized, Claude uses the owner's entry. The plugin covers the rule in `shared/connector-neutrality.md` under the heading "One connector, two registrations".